**Nest subagent allow lists inside the session agent's list**

When planning web access for a multiagent session in the Claude Managed Agents beta, start from the `allowed_domains` of the session's agent, then give every agent in the `predefined_agents` list of `subagents` an `allowed_domains` list that falls within it. A web tool reaches a host only if all applicable lists cover that host. Lists with no overlap leave `web_search` or `web_fetch` available but failing on each call. Nesting the lists is how to avoid that failure, whose error text includes `no domain is permitted`.